To keep things tidy, a consultant named Olu has made a single Cloud Storage bucket for a client's use of Claude on Google Cloud's Agent Platform, intending to point both US and EU traffic at it.

He needs two buckets, because a bucket can serve only one region. The setting is the `storage` parameter, the customer-owned storage control, of the Claude API beta endpoint Update Google-Managed Project Data Controls, `POST /v1/organizations/providers/google/projects/{project_number}/data_controls`. With `type: "enabled"` it turns the control on or changes its buckets while it is on. The optional `buckets` map is keyed by region code, such as `us` or `eu`: an object with `project_number` and `bucket_name` sets that region's bucket, `null` removes it, and a region left out keeps its bucket.

```json
{
  "storage": {
    "type": "enabled",
    "buckets": {
      "us": {"project_number": "123456789012", "bucket_name": "client-claude-us"},
      "eu": {"project_number": "123456789012", "bucket_name": "client-claude-eu"}
    }
  }
}
```

At least one region must have a bucket while the control is on.